After registering a new place for his organization's telemetry, a site reliability engineer named Oskar keeps refreshing his dashboard, unsure whether he configured things correctly. He would rather try the setup deliberately from his deployment script than sit and watch.

The Anthropic TypeScript SDK has a beta method for testing a telemetry destination. It is called `test`, it sits on `client.beta.organization.telemetryDestinations`, and it takes the destination ID followed by request parameters:

```ts
const result = await client.beta.organization.telemetryDestinations.test(
  destinationID,
  { ...params },
);
```

The method sends POST /v1/organizations/telemetry_destinations/{destination_id}/test. Its return type is `BetaTelemetryDestinationTestResponse`, which differs from the `BetaTelemetryDestination` that `create`, `retrieve` and `update` return, so Oskar types the variable in his script accordingly.